Where does a developer find the `parent_thread_id` or the `agent` snapshot for one subagent in a multiagent Claude Managed Agents session? Both are fields of the session thread, the event stream that belongs to that subagent, along with `status`, `stats` and `usage`. Sending `GET /v1/sessions/{session_id}/threads/{thread_id}` retrieves the thread with these fields. That beta endpoint is named GetThread, and the Python and TypeScript SDKs wrap it as `client.beta.sessions.threads.retrieve`, adding the `managed-agents-2026-04-01` beta header automatically.